# `scroll` and `scroll_to` in the Claude Messages API browser toolset: a comparison

The browser toolset of the Claude Messages API has two scrolling tools. They differ mainly in how each one names a place on the page.

| | `scroll` | `scroll_to` |
|---|---|---|
| Purpose | Scroll at a viewport position | Scroll an element into view |
| Input type | `BrowserScrollInput` | `BrowserScrollToInput` |
| Target type | `BrowserCoordinateTarget` | `BrowserRefTarget` |
| Target's `type` value | `"coordinate"` | `"ref"` |
| Direction field | `scroll_direction` | none |

**Pointing with pixels.** A `scroll` call must use a coordinate target. That target holds `x`, counted in pixels from the viewport's left edge, and `y`, counted in pixels from its top edge. Neither may be below 0. The pixels are viewport pixels, so they share a frame with a full-viewport screenshot. The call also sets `scroll_direction` to `"up"`, `"down"`, `"left"` or `"right"`.

```json
{
  "scroll_direction": "down",
  "target": { "type": "coordinate", "x": 400, "y": 300 }
}
```

**Pointing with a reference.** A `scroll_to` call names an element through a `ref` string such as `"ref_7"`.

```json
{
  "target": { "type": "ref", "ref": "ref_7" }
}
```

The reference is a value returned by an earlier `read_page` or `find` result, and it has two limits. It is scoped to the tab that produced it, and it goes stale after navigation or a major re-render.

When the goal is to move in a given direction at a known point in the viewport, `scroll` is the matching tool. When the goal is to bring a particular element on screen and a current reference to it exists, `scroll_to` is the matching tool.